**I'm writing a ticket for a teammate to review our code for preserved thinking on Claude Opus 5.5. What should the ticket require?**

List two tasks and mark only one as required. Preserved thinking is the Claude API check that ties each `thinking` block's `signature` to the `system` prompt, tools and messages before it, so the review hunts for code that edits content already sent.

The optional task is a regex scan with `prefix_diff.py --scan`, which produces leads to read. The mandatory task is a manual read of the places where edits hide: prompt assembly, tool declaration, history management, one-request injections, modes, tools listed in the prompt, persistence and resume, thinking handling, and sessions. State in the ticket that the manual read happens whatever the scan returns, whether many leads or none.